Two friends from the same bootcamp face opposite choices. One, a backend developer, has been offered her first team to manage. The other manages eight people and is thinking of returning to code. The same session addresses both of them. "Back to Individual Contributor (IC)", a guest lecture that Anthropic's claude.com site lists for December 17, 2026, 5:00 to 6:00 PM PT, is meant to help attendees decide whether a move between individual contributor (IC) and manager fits where they are now, in either direction. The lessons come from Ryan Law of Grab, who has switched tracks more than once and whose views are his own, not Anthropic's. The listing also says attendees will leave with a picture of what being a senior IC looks like in the AI era.